**Changing two models in one request**

Suppose a team wants to move an agent in Claude Managed Agents (beta) to a newer Claude model, but the second model that the agent consults isn't compatible with the new one. An update that changes only the main model leaves an invalid pair, and the API rejects it with a 400 error. The way through is a single update that carries both the new main model and a compatible replacement for the consulted model. That consulted model is the agent's advisor, and the validity check applies to the pair as it stands after the update.